A developer at a translation agency runs a hosted agent over client manuscripts. One morning a typo slips into the repository that the agent is meant to work in, and she worries that the agent will burn through tokens before anyone notices the manuscripts are missing. She considers writing a preflight script that runs the agent just to check.

Claude Managed Agents already catches this earlier. A session is one run of the agent, and the call that creates it, `sessions.create()`, resolves the resources attached to that session. A bad mount therefore surfaces at session creation, before any tokens are spent. Her runtime code should watch for a failure at `sessions.create()` and report it there. The kickoff event, such as `user.message`, goes out only after creation has succeeded with the corrected mount.